A Claude Managed Agents session (beta) goes idle when a turn is refused, and code that follows the session's stream has to work out whether a refusal was the reason. The rule is to look for `"refusal"` in two places and accept a match in either. A refused turn may report `"end_turn"` as its stop reason type, or may have `null` details. The two places are `stop_details.type` and `stop_reason.type`, on the `session.status_idle` event that ends the turn.